**Cleaning up session directories on a self-hosted runner**

Sessions on Claude Code's self-hosted runner have per-session directories located under `<base-dir>/_sessions/`. An operator who wants those directories deleted as each session ends has had an option for it since version 2.1.268 of Claude Code. The behavior must be requested explicitly, because its default is off. The option is the `--remove-session-state` flag:

```bash
claude self-hosted-runner --remove-session-state
```